Consider an eligible customer of yours that uses Claude internally and also serves it to its own customers. Only the internal requests can get zero data retention (ZDR), and the others belong in a workspace with 30-day retention. That workspace also carries requests for your customers who aren't eligible, while a different workspace with ZDR carries eligible traffic. The split applies to the Claude models that your Platform Zero Data Retention terms cover, and it is the step called separating eligible traffic.